The Claude desktop app has a built-in browser, and an organization setting lets members bring cookies and site data from other browsers into it. Each change to that setting is visible in the Claude Compliance API: `GET /v1/compliance/activities` returns a `ClaudeOrganizationSettingsUpdated` activity, and its `updates` array includes a `BuiltInBrowserDataImportEnabled` object with the type `built_in_browser_data_import_enabled`.